Three things must happen on the worker before a gracefully stopped session counts as finished in self-hosted Claude Managed Agents, which is in beta. The worker has to see the stop request on its next lease heartbeat, cancel the in-flight tool calls of that session, and send its confirmation. Until all three are done, the session's work item reads `stopping`, and afterward it reads `stopped`. This sequence is the default behavior of `POST /v1/environments/{environment_id}/work/{work_id}/stop`, the call an operator makes to end one particular session.